"Cowork Workshop: Foundations" is an on-demand webinar from Anthropic's Cowork team. It runs for one hour and gives a hands-on introduction to Cowork, which Anthropic describes as the mode of Claude that goes beyond chat to delegate real, multi-step work. The session goes from setup to a finished deliverable, shows how to teach Claude the way a team works, and walks through the tools that let Cowork gather context. Its featured speakers are Amelia Pedone (Customer Success at Anthropic) and Matt Piccolella (Product at Anthropic).